With sixty repositories to cap, Noor has started opening each one and typing the same dollar amount, planning a higher figure only for the main API.

Claude Code Review has a shorter route for Owners. In **Organization settings > Claude Ship**, the **Monthly spend limit per repository** row under the **Repositories** table sets one default limit for all repositories. The amount isn't divided among them: each repository gets the full amount. For the main API, Noor sets a limit on that specific repository, which overrides the default. To undo the limits she already typed by hand, she clears each repository's field and clicks **Save**; the default then applies, if one is set. Amounts are US dollars at list price, before discounts, and her organization's other limits still apply.